A video editor at a small production studio opens Claude Desktop on 3P on her MacBook, tries to sign in with her work account, and gets "The OS identity broker is unavailable" instead of an account picker. She sends a screenshot to Tomás, who manages the studio's Macs.

The OS identity broker is the native Microsoft sign-in component that Claude Desktop on 3P uses for a brokered Microsoft Entra ID sign-in. On macOS, it is provided by the Intune Company Portal app together with the Microsoft Enterprise SSO plug-in. The error means that the Mac does not meet the broker's device requirements.

Tomás has two things to confirm on her machine:

1. The Intune Company Portal app is installed.
2. The Enterprise SSO configuration profile is deployed to the device.

These two checks are specific to macOS. On Windows, the check is whether the device is Entra joined or registered.